**Matchers in Claude Code hooks**

A matcher is the field of a Claude Code hook entry that selects tools by name. The hook-development skill in Anthropic's plugin-dev toolkit shows four forms, in this order: an exact match, multiple tools separated by pipes, a wildcard for all tools, and a regex pattern (here, all MCP delete tools).

```json
"matcher": "Write"
"matcher": "Read|Write|Edit"
"matcher": "*"
"matcher": "mcp__.*__delete.*"
```

Matchers are case-sensitive.